**New to this. Does the HubSpot integration for Claude have anything for segments, or for finding past conversations with customers?**

It has tools for both. For segments, the HubSpot integration listed in the Claude marketplace includes `manage_segment` and `query_segments`. For communications, it includes three tools: `search_communications`, `search_conversations` and `get_conversation_channel_metadata`. That makes two segment tools and three communication tools, listed together with the integration's CRM record, property, social media and marketing tools. The listing names pre-call prep and full account visibility among the integration's uses.